**Sending MCP tools to the Messages API from Rust**

Tools listed by a Model Context Protocol (MCP) server have to be converted into the Messages API's shape before a Rust client can offer them to Claude. That shape needs a name string, an optional description and an input schema held as a JSON value. When a tool has no description, the field is omitted from the serialized request, thanks to this attribute:

```rust
#[serde(skip_serializing_if = "Option::is_none")]
description: Option<String>,
```

In the tutorial client `mcp-client-rust`, the type carrying this field along with `name: String` and `input_schema: Value` is called `ToolDefinition`.